Writing "students understand [standard]" is not accepted as a goal for a formative math check. What takes its place is a pair of one-thought sentences under about 30 words: an opening "Students can …" statement of what a student who has this can do, limited to the confirmed focus, followed by a sentence on how it appears in the check's items. The `k12-check-for-understanding` skill in Anthropic's `anthropics/k12-teacher-skills` GitHub repository gives Claude this format for the Learning goal field of the teacher guide's meta block.